Staff at a veterinary clinic notice the same reminder draft twice in their scheduling assistant's log whenever the server process restarts mid-job. The PHP code picks up its agent session again, and events from the stored history show up a second time on the live feed.

For Claude Managed Agents (the `$client->beta` namespace of the PHP SDK), the fix is a lookup table keyed by event ID. With `$stream` already opened through `streamStream()` and a streaming Guzzle transporter, record the history, then filter the live events:

```php
$seenEventIds = [];
foreach ($client->beta->sessions->events->list($session->id)->pagingEachItem() as $event) {
    $seenEventIds[$event->id] = true;
}

foreach ($stream as $event) {
    if (isset($seenEventIds[$event->id])) {
        continue;
    }
    $seenEventIds[$event->id] = true;
    // handle the new event
}
```

The `isset` check drops anything the history already contained. Marking each fresh ID inside the second loop keeps the table current as the session continues.